**What "Not eligible" under HIPAA means for an MCP tunnel**

An MCP tunnel on Claude Platform joins a workspace to Model Context Protocol (MCP) servers on a private network, using cloudflared (Cloudflare's open-source tunnel connector) and Anthropic's routing proxy. For HIPAA, this research preview feature has the status "Not eligible." A workload that depends on HIPAA eligibility therefore goes uncovered when it uses a tunnel. The endpoint listed as applicable for that status is `/v1/tunnels`.